Nothing is failing in the recipe-scaling app. Caterers get correct quantities for 200 guests, yet the conversion runs noticeably longer than such a job should. Separately, they have asked for a mode where they can swap an ingredient and get a quick reply.

Each complaint matches a signal for reducing effort on Claude Fable 5. Effort is the primary control over the trade-off between intelligence, latency and cost. The first signal is a task that completes but takes longer than necessary. The second is wanting a quicker, more interactive working style. If the app runs at `high`, the default for most tasks, its developer can step down to `medium` or `low`, the levels suited to routine work. Claude Fable 5 still performs well at those lower settings.